A solo advisor half expects software to hand him three competing ways to fix a client's allocation and mark one as best. The portfolio-rebalance-review skill in Anthropic's Claude for Financial Advisors plugin is written to do neither. Its instruction is "One plan, not a menu of approaches": Claude drafts a single rebalance plan and does not draft a second or a third unless the advisor asks for one, an option that the close of the review's Step 6 offers. Every row of that plan is presented as a draft laid out for the advisor to weigh, never as a recommendation or as advice. The skill gives the reason directly: the advisor owns suitability and best execution. If this advisor wants another approach set beside the first, he requests it.